Adaeze is writing an onboarding note for new game developers at her studio. She wants their terminals to pick up the level-design instructions that the studio provides on claude.ai, and she would like to avoid asking anyone to set an extra variable.

Claude Code's skill sync covers this, on v2.1.273 or later. Without `CLAUDE_CODE_SYNC_SKILLS`, a terminal session needs two things together to download the skills enabled for a claude.ai account: a `/login` sign-in with that claude.ai account, and feature-flag fetching. One exception applies to the second condition. A session that sets only `DISABLE_TELEMETRY` or `DO_NOT_TRACK`, which turn fetching off, can still sync on v2.1.341 or later, unless `ANTHROPIC_BASE_URL` also points at a non-Anthropic host. Her note tells developers to run `/login`, restart Claude Code, and check `/skills`.